The Spinach AI plugin, according to its listing in the Claude marketplace, gives users access to three kinds of content from their team syncs: summaries, key decisions and action items. The listing also names three things a user can do with Claude once the meeting history is connected, which are asking questions about recent discussions, tracking open tasks and recalling specific project details.